The `pre-meeting` skill in the Claude for Financial Advisors plugin tells Claude to write the client review prep only from the data sources the skill names and from what the advisor provides. On its own initiative, Claude is not to use web results, fetched pages, or remembered articles, analyst notes or studies to add to, fill out or check the prep. The skill's stated reasoning is that a web result is often wrong or lacks the context to help an advisor, and that unvetted content which sways a client's decision is a liability that a vetted provider's content is not.